Environment variables still work in Claude Code cloud environments now that network secrets exist. They come with a caveat: anyone who uses the environment can read its variables. Network secrets, which are API keys or tokens stored on the environment for Claude to use without seeing them, are a second option. This option keeps a key out of the session's virtual machine (VM).